**I'm Workspace Admin on our Claude Platform workspace, so why am I unable to add a service account to it?**

Workspace Admin alone isn't sufficient, because your organization role matters too. Adding a service account requires being either an organization admin, or an organization developer who is also a Workspace Admin in that workspace. If your organization role is user, you meet neither condition.

Someone who qualifies does it on the Service accounts page of the Claude Console, at `platform.claude.com/keys/service-accounts`, by selecting **Add to workspace** in the account's menu or on the account's own page. To confirm the result, filter the list on that page by workspace, which shows the service accounts in that one workspace.